# IP allowlisting for Claude organizations: the core mechanism

An IP allowlist is a set of IP ranges that an organization trusts. When IP allowlisting is on, Anthropic accepts covered requests to that organization only from those ranges. The main benefit appears when an API key leaks: an attacker outside the trusted ranges finds the key much harder to use, which can prevent data leaks and makes charges for abusive use less likely.

The feature is in beta. It is offered under the agreement that your organization has with Anthropic, for example the Commercial Terms of Service and the Service Specific Terms. Its settings and behavior can change while the beta lasts.

## One list, checked on each covered request

An organization admin or owner enters the ranges in settings, and the resulting list covers the whole organization. The Admin API can also change the list, which lets you manage it from your own systems. Whenever a covered request arrives, Anthropic compares its public IP address with the list and denies the request if that address isn't allowed.

## What a denial looks like

Programs and people experience the denial differently.

An API request to a covered endpoint is rejected. The Messages API, for example, responds with a 403 `permission_error` and this message:

```text
Your IP address isn't in this organization's allowed range.
```

A person on a disallowed address sees a page titled **Your current network can't access this organization**. Rank gives no exemption: organization admins are blocked as well, and so are owners in Claude Enterprise. An organization can optionally give them a way back in to avoid lockout. That route opens only the allowlist settings and nothing else in the organization.